**Q: The debug skill in Anthropic's Engineering plugin is only for cases where I have a stack trace, right?**

No. An error message or stack trace is one intended trigger, but the skill's description in the knowledge-work-plugins repository lists others. It is also meant to be triggered by phrases such as "this works in staging but not prod" or "something broke after the deploy". More generally, it applies when behavior diverges from what is expected and the cause isn't obvious. A problem that produces wrong results with no error text still fits, and the `/debug` command accepts a problem description as its argument in place of an error message.